VPC Service Controls perimeter changes can take up to 30 minutes to take effect. This applies to the ingress and egress rules you add so that a Claude Tag Google Cloud identity connection can exchange Claude's token, act as a service account, or call a Google API. To confirm that the rules work, ask Claude to run the request that failed.